**Can a stream reveal how fast its fallback model ran?**

It can't. When a streamed Claude API response begins on one model and a fallback model steps in after a refusal later in the stream, nothing in the response reports the second model's speed. The only speed indicator is fixed at the stream's first event, so a dashboard that shows "fast" may be describing just the opening attempt. That indicator is `usage.speed`, the field to read whenever you want to know which speed ran, with this streaming gap in mind.